Switching to global routing after Claude Platform's migration from the legacy US-only opt-out takes two edits to the workspace's inference geo settings. The migrated workspace starts with `allowed_inference_geos: ["us"]` and `default_inference_geo: "us"`. First include `"global"` among the allowed geos, then set `default_inference_geo` to `"global"`. The default must be one of the allowed geos, which is why the first edit matters. The change suits organizations whose data residency requirements have changed and that want better performance and availability.